Jun's new settings page passed its tests and its typecheck, and Claude Code reported the task complete. When Jun opened the app later, the save button was hidden behind another panel. No test had looked at the screen.

Claude Code's `/verify` command is aimed at this gap. Run in the session after Claude says it's done, it has Claude build the app, run it and look at the result. That step catches the sort of problem that slips past tests and typechecks.

For the next change, Jun waits for Claude's report that the work is finished, then types `/verify` in the same session. It comes in addition to the pass-or-fail checks already in the repo, and Jun should still ask for evidence, such as a screenshot or the command Claude ran and its output.